**Guards for a "summary plus last three messages" strategy**

Q: After each threshold compaction I rebuild my list as the `compaction` block plus the three newest messages. We're adding async tools. What should gate that rebuild?

A: Run two tests at every compaction. First, was an async call still running at the block, with its latest `tool_result` showing `status: "running"`? Second, does any of the three newest messages hold a `tool_result` for a call made before them? A yes to either means the calls need the original messages. Keep your list, append the response, and continue the request. In Python:

```python
messages.append({"role": "assistant", "content": response.content})
```

Detect compaction by finding the block in the response content rather than by `stop_reason`. Threshold compaction on the Claude API is in beta (`compact-2026-01-12`).